# The life of a user profile, in order

The User Profiles API, part of the beta API reference on platform.claude.com, is for platforms that serve their own end customers. A platform registers each customer as a user profile, and each request can then name who it is for. The stages below follow one profile from registration to removal.

**1. Registration.** The platform calls Create User Profile for one end customer. The call returns an ID, which the platform sends on the requests it makes for that customer.

```
POST /v1/user_profiles
```

**2. Checking what is stored.** With the ID in hand, the platform can fetch that single profile and look at the details held for it. It can also list the profiles in its organization, which arrive newest first by default.

```
GET /v1/user_profiles/{user_profile_id}
GET /v1/user_profiles
```

**3. Sending the customer to the Verification Portal.** Create Enrollment URL produces a link for the profile's end customer. The link sends that customer to the Verification Portal from Claude Platform on AWS.

```
POST /v1/user_profiles/{user_profile_id}/enrollment_url
```

**4. Removal.** Delete User Profile removes the profile. One occasion for calling it is an end customer closing their account.

```
DELETE /v1/user_profiles/{user_profile_id}
```

Only the create and list calls use the bare `/v1/user_profiles` path. The get, enrollment and delete calls carry `{user_profile_id}` in the path because each acts on one particular profile.